**Walkthrough: reading changes in Claude Code's earlier diff viewer**

Claude Code still includes an earlier diff viewer, and the `DiffDialog` keybinding context controls it. To reach it, disable the `cc-plugin-diff` mod in `/plugin`, then run `/diff` outside fullscreen rendering. If the mod is enabled, `/diff` shows the diff dialog and these actions don't reach it.

The viewer has a file list and a detail view that shows one file's diff.

**In the file list**, Up or K runs `diff:previousFile`, and Down or J runs `diff:nextFile`. From v2.1.283 the list also answers to the Select actions, through their default keys and your own `Select` bindings: `select:previous` and `select:next` change files, and `Enter` opens the selected diff by way of `select:accept`. Put a Select action in a `DiffDialog` block to rebind it for this list only. To change the diff source, the viewer offers Left (`diff:previousSource`) and Right (`diff:nextSource`).

**In the detail view**, Up, K, Down and J scroll one line at a time. Pager-style keys cover larger distances:

| Keys | Action | Movement |
| :- | :- | :- |
| PageUp | `scroll:pageUp` | Half a viewport up |
| PageDown | `scroll:pageDown` | Half a viewport down |
| Shift+Space, B | `scroll:fullPageUp` | A full viewport up |
| Space | `scroll:fullPageDown` | A full viewport down |
| G, Home | `scroll:top` | To the top |
| Shift+G, End | `scroll:bottom` | To the bottom |

These bindings live in `DiffDialog` and work only in the detail view. The defaults of the `Scroll` context stay as they are.

**To leave**, press Escape for `diff:dismiss`. From the detail view it returns you to the file list, and from the file list it closes the viewer.